**Q: Typed "hi" into Claude Code's agent view and got `Too short`. Why?**

The input at the bottom of agent view, the research preview screen opened with `claude agents`, dispatches a new background session. It expects a task description and not a conversational opener. Any prompt shorter than four characters is rejected with the `Too short` hint, so that a stray keystroke doesn't start a session. Your "hi" has only two characters.

Describe what you want the session to do instead, then press `Enter`:

```text
investigate the flaky checkout test
```

That prompt starts a session, which shows up as a row in agent view. You can attach to the row later to enter the full conversation.